Reading the request fragment below, a reviewer sees two model IDs and needs to know which does what.

```json
{
  "model": "claude-haiku-4-5",
  "tools": [
    {"type": "advisor_20260301", "name": "advisor", "model": "claude-opus-5-6"}
  ]
}
```

The outer ID, `claude-haiku-4-5`, is the faster, lower-cost executor. The inner ID selects the higher-intelligence advisor, here Claude Opus 5.6, through the `model` field of the Claude API's beta advisor tool definition. One condition applies to this choice: Claude Opus 5.6 requires data retention, so organizations that don't meet the requirement receive `400 invalid_request_error`.